Halfway through an adult outpatient trial, a site manager learns that one enrolled man has been sent to prison. The study was never aimed at people in custody, so she wonders whether the extra protections concern her team at all. The NIH/FDA protocol template in Anthropic's Clinical Trial Protocol skill, a Claude Code skill in the anthropics/healthcare repository, addresses exactly this case. Section 5.5, "Strategies for Recruitment and Retention," lists prisoners among vulnerable participants, points to OHRP guidelines, and notes that "these regulations apply if any participants are members of the designated population, even if it is not the target population." Its example is a participant who becomes a prisoner during the study. What matters is who is actually in the trial, so by the template's account the regulations apply here. The skill itself is not medical, legal or regulatory advice.